**Slack session-length policy and Claude Tag**

A Slack session-length policy, the organization's rule for how long sessions may last, is not enforced on Claude Tag, the Claude app that responds in Slack channels and DMs. Session length enforcement is among the controls an admin might look for that Claude Tag doesn't have, so the policy shouldn't be counted on to limit this surface.